**Which class do I extend for a desktop-control driver in the TypeScript SDK?**

Extend `BetaAbstractComputerToolset20260801`, the beta class that the Claude TypeScript SDK provides for the computer use tool. A driver is your subclass that operates the desktop. The class and its helper types all come from `@anthropic-ai/sdk/helpers/beta/toolsets`. Let your constructor accept toolset options with an empty default, and hand them to `super`:

```typescript
import {
  BetaAbstractComputerToolset20260801,
  type BetaComputerCursorPositionResult,
  type BetaComputerToolsetOptions,
  type BetaScreenshotResult,
  type BetaToolsetCallContext
} from "@anthropic-ai/sdk/helpers/beta/toolsets";

class MyDesktop extends BetaAbstractComputerToolset20260801 {
  constructor(
    private display: Display,
    options: BetaComputerToolsetOptions = {}
  ) {
    super(options);
  }
}
```

`Display` here is the type of your own wrapper around whatever controls the machine, such as a VNC client or `xdotool`. Options like `confirm` reach the base class through `super(options)`.